**Lasting 404 causes shared by all three platforms**

A lasting 404 on a Safety Cases API message read (a request to read a flagged message) has some possible causes that don't depend on the platform. The message may have expired, it may no longer be flagged, or none of your Safety Cases may list it. These apply equally on Claude Platform, Claude Platform on AWS, and Claude Models on Google Cloud (Anthropic managed).